`Authorization` and `x-api-key` are the two credential headers on Claude Code's gateway model discovery request, the startup call to `/v1/models` that populates the `/model` picker. From v2.1.248 onward, Claude Code sends both and leaves out a header whose value doesn't resolve. Versions before v2.1.248 send a single header: `Authorization` when `ANTHROPIC_AUTH_TOKEN` is set, and `x-api-key` otherwise.